**I talk to a few different AI assistants and keep losing track of what each one was doing. Someone mentioned Taskaid in the Claude marketplace. What is it, and who's behind it?**

Taskaid is a plugin listed in the Claude marketplace, and it is made by Satria Technologies Private Limited. The listing carries the "Anthropic verified" mark. Its stated purpose matches the problem you describe: the listing calls it "Task management between you and your agents." According to that description, Taskaid keeps work, context and next steps connected across conversations and across assistants, so the tasks it covers are not tied to a single chat or a single assistant.